Fund finance and treasury is a back-office seat in Anthropic's guide "The AI investment firm". For this function, the guide's operating model has Claude take on close prep, shadow NAV (net asset value) tie-outs and fee checks. Valuation calls and the administrator are the two items that the guide lists as staying with the team.